Before committing to a design, Kofi, a solutions consultant, likes to lay out every available part. He is sketching an agent on paper and wants to know what he can choose from without building anything new.

The breakouts in Anthropic's Agent SDK workshop (`anthropics/agent-sdk-workshop`) are exercises in assembling agents from a pre-built component library with two kinds of parts. There are six tool categories:

- `schedule`
- `knowledge`
- `support`
- `ops`
- `code`
- `memory`

There are also six sub-agents:

- `researcher`
- `summarizer`
- `classifier`
- `verifier`
- `writer`
- `procedure_runner`

Kofi records his picks from these two lists in the breakout's `config.py`, alongside the system prompt, and runs `./workshop breakout <name>` to try the combination. If he has his own use case in mind, the `freeform/` breakout offers a blank canvas with the full library.